The `agent:` argument of `$client->beta->sessions->create()` accepts an array with the keys `type`, `id` and `version`, which points a Claude Managed Agents session at one specific version of an agent. In the PHP SDK (1.0.0+), `type` is `'agent'`, and the other two values come from an agent that has already been created.

```php
$session = $client->beta->sessions->create(
    agent: ['type' => 'agent', 'id' => $agent->id, 'version' => $agent->version],
    environmentID: $environment->id,
    asyncTools: ['type' => 'enabled'],
    title: 'Quickstart session',
);
```